**Would more effort make Claude Haiku 5.5 fill in the `thinking` field?**

*Our eval logs used to capture a reasoning summary from Claude Haiku 4.5. Now that column is blank, and I was about to turn effort up.*

Effort is the wrong setting for this. `output_config.effort` controls how much Claude Haiku 5.5 thinks, whereas the visibility of the thinking text depends on `display`. By default, the model returns thinking blocks with an empty `thinking` field and only a `signature`. Add `display` to the adaptive setting in your Messages API request:

```json
"thinking": { "type": "adaptive", "display": "summarized" }
```

With that value, Claude Haiku 5.5 returns summarized thinking, as Claude Haiku 4.5 does, and your logs have text to record again. Requests that leave `display` out keep getting empty thinking text.